A biostatistician is adapting an automated trial-forecasting workflow and wonders whether the instructions for the modeling step must be rewritten for every new drug. In the Clinical Trial Forecast skill, in the anthropics/life-sciences GitHub repository, those instructions are a reusable template. The simulation brief, `prompts/sim_brief.md`, opens with placeholders:

```
Model: {{target_description}}.
Technical success: {{success_definition}}.
Project: {{indication}} · asset: {{asset}} · report goal: {{goal}} · decision: {{decision}}.
```

These slots cover the model to build, the definition of technical success, the indication, the asset, the report goal and the decision. A seventh placeholder, `{{n_sims}}`, appears in the run command and holds the number of simulations. The rest of the brief is fixed text: the rule about the parameter sheet and the list of deliverables.